Marta is a freelance translator who has paid for Claude's Pro plan every month for a long while. She uses it on nearly every working day and expects to keep doing so, and she wonders whether paying month by month is the cheapest way to hold on to it.

The Pro plan can also be billed annually, meaning once a year, and moving from monthly to annual billing saves money on the subscription. Marta makes the change by opening Settings > Billing, clicking "Adjust plan" next to her Pro subscription details, and choosing "Get Pro annual plan" on the upgrade page. The next screen shows the annual price. Once she has reviewed it, she clicks "Confirm subscription." Whatever time is left on her current month is credited to the first annual invoice.